**`worktree.baseRef` (Claude Code setting)**

`worktree.baseRef` chooses the git ref that new Claude Code worktrees branch from. It is a string with two possible values. `"fresh"`, the default, branches from `origin/<default-branch>` and gives a clean tree that matches the remote. `"head"` branches from your current local `HEAD`, so the worktree contains unpushed commits and feature-branch state. The key can go in user, project, local, or managed settings.

```json
{
  "worktree": {
    "baseRef": "head"
  }
}
```